**Q: How would my code find out whether a given Claude model can run with no thinking at all? Maintaining a hand-written list feels fragile.**

Ask the Models API. Whether a Claude model can run without thinking is something that you can check there, so your code can look up the answer for the model it is about to call. The way to perform that check is described at `https://platform.claude.com/docs/en/build-with-claude/thinking.md`. That page also documents the thinking configuration per model and says which models can run without thinking. Since the configuration is given model by model, consult the entry for each Claude model that your application uses.